A site reliability engineer wants activity data from the company's Claude desktop apps to land in the monitoring platform his team already watches. The platform, he learns, takes data only in its vendor's format.

The company uses Claude Desktop on 3P, the desktop app connected to a third-party inference provider, and its monitoring route is OpenTelemetry export to the organization's own collector. The receiver of that export must accept OTLP, the OpenTelemetry protocol, over HTTP in both protobuf and JSON. A receiver that handles only one of the two encodings doesn't meet the requirement.

Since his platform accepts only its own format, he runs an OpenTelemetry Collector, directs the export to it, and has the Collector forward the data to the monitoring platform.